Grace is finishing a kiosk app for a garden center on a tight deadline. The server it relies on sends a stream of status text and numeric updates during slow lookups. She wants only a simple bar for shoppers, and she worries that skipping the rest will break something.

Logging and progress notifications in the Model Context Protocol (MCP) are entirely optional to implement. They are purely user experience enhancements that help people understand what is happening during long-running operations. An application can ignore them completely, show only certain types, or present them in whatever way makes sense for it. In her Python MCP SDK client, Grace can pass a `progress_callback` to `session.call_tool()` to drive the bar and leave the log messages undisplayed.